**What timeout applies while I wait for a slow tool's result?**

*Claude ended its turn with an async call still running. How long before the API times it out?*

It won't. For async tools on the Claude Messages API, where a call is marked `status: "running"` and answered later, the API keeps no connection open during the wait and measures no timeout. Your application sets the limit, and it should be longer than your slowest tool takes: if a test run needs 4 minutes, allow more than that. When the limit passes, end the running calls early by giving each one a `failed` result. That result only tells Claude the call has ended, so stop the underlying work in your own code.